A developer is building a timeline website that traces AI model releases and links each one to its maker's in-depth documentation. For Claude Mythos Preview she has reused the link that covers Claude Fable 5 and Claude Mythos 5, assuming everything named Mythos lives together.

That entry needs a different link. Claude Mythos Preview has a standalone system card, the kind of document in which Anthropic gives detailed documentation of a Claude model. Its address is https://www.anthropic.com/claude-mythos-preview-system-card.

The combined Fable and Mythos system cards are separate documents, and they cover the numbered pairs: versions 5, 5.1 and 5.2. On her timeline, Claude Mythos Preview should point to its own card. The Model cards page of the Claude Platform documentation lists it as the Claude Mythos Preview System Card.